**Q: A coworker's instructions say to open Build, then Models, to copy the Claude key, but my Foundry portal has no such menu. What's going on?**

You're likely in the classic layout of the Microsoft Foundry portal, which appears when the **New Foundry** toggle is off. In classic, you find and deploy Claude models from **Model catalog** in the left pane, and you view deployments and their endpoint details under **Models + endpoints**, in **My assets**. Your coworker's steps describe the new portal, with the toggle on. There you select **Build** in the upper-right navigation, then **Models** in the left pane, and open the deployment. Its **Details** tab shows **Target URI** (the endpoint URL) and **Key** (the API key).